Load shedding is the case that the Model Context Protocol (MCP) 2026-07-28 schema uses to show a server result with no requests for the client to fulfill. The result contains `resultType` and a `requestState` string, and `inputRequests` is absent:

```json
{"resultType": "input_required", "requestState": "eyJwcm9ncmVzcyI6IjUwJSIsInN0YXRlIjoicHJvY2Vzc2luZyJ9"}
```

Because either `inputRequests` or `requestState` satisfies the requirement that one MUST be present, this object is a valid `InputRequiredResult`.